`tres-upload-tx-header-validation`, `tres-settings-management` and `tres-request-skill-update` are three utility skills in the TRES Finance plugin for Claude Code. The first validates the headers of bulk transaction CSV files. The second manages organization and platform settings via MCP (Model Context Protocol). The third submits feedback about the plugin, also via MCP.